**Can my service look up its rate limits in code, and tie requests to our end customers?**

*We build a product on Claude Models on Google Cloud (Anthropic managed), and I'd rather not hard-code numbers.*

Both are supported. The Rate Limits API is available on Claude Models on Google Cloud (Anthropic managed) for reading limits, and its endpoints use the base URL without the workspace. For attribution, use user profiles, the feature for end-customer attribution.

Spend limits are a separate control from rate limits. They're available at both the organization level and the workspace level, and you find them in the Claude Console.